**MCP Inspector for prompts**

The MCP Inspector is the tool for testing prompts, the pre-built instruction templates of a Model Context Protocol (MCP) server, before they are deployed. It displays exactly which messages will be sent to Claude, including how variables are interpolated into the template. With that view, the server author can verify the prompt looks correct before users begin relying on it.